By the time the Compliance API's Activity Feed serves a new Access Transparency event, Anthropic has already written that event to the organization's transparency log (beta). The sequence starts when the event becomes eligible for the feed: it is appended to the log first and served second. What gets appended is a deterministic serialization of the event's documented fields, and that serialized entry is called a leaf.